A fourth-grade teacher asks Claude for a fractions lesson and wants handouts she can fix up herself and then run through the office printer. The `k12-lesson-plan-creation` skill, one of the agent skills in Anthropic's GitHub repository anthropics/k12-teacher-skills, covers this in its file `rendering/claude-artifact.md`. The file applies under one condition: step 5b of the skill has found a Design type, the type from which a Design canvas is created.

When that condition holds, the file has Claude make one Design canvas for the lesson. The canvas holds the lesson's Design pages as US-Letter pages. The teacher edits those pages in place in Claude, and when she is ready to print, she exports them as a PDF. A second lesson would get a canvas of its own, since the rule is one canvas per lesson.